# Questions and answers on `sources` in the Claude Tag Slack workspace data source

These answers cover `anthropic_beta_claude_tag_slack_workspace`, a data source of the Anthropic Terraform provider, which is in public beta. Its read-only `sources` attribute gives, for each setting, the settings level that the value in `settings` comes from.

**Do `sources.model` and `sources.reply_mode` have different shapes?**
No. Their nested structure is identical, so any path beneath one has a counterpart beneath the other.

**Is there an identifier to read under `default` or `slack_default`?**
None is documented. For both `sources.model` and `sources.reply_mode`, these two members list no nested attributes.

**Where is a parent channel identified?**
It appears in `sources.model.slack_parent_channel` and `sources.reply_mode.slack_parent_channel`. Each has a read-only String named `slack_channel_id`, which holds the parent channel's identifier. Values begin with `slch_`.

**Which member uses Slack's own identifiers?**
The `slack_grid_channel` member does. Under either `sources.model` or `sources.reply_mode`, it contains a read-only attribute called `slack`, described as "Slack's own identifiers for the channel under that other workspace." Its two fields are reached through paths like these:

```text
sources.model.slack_grid_channel.slack.channel_id
sources.model.slack_grid_channel.slack.workspace_id
```

**What do those two Slack values look like?**
Both are Strings. A `workspace_id` is Slack's identifier for the workspace that the channel is in. It starts with `T`, and `T0123ABCD` is an example. A `channel_id` is Slack's identifier for the channel itself. Its first letter is `C` or `G`, and `C0456EFGH` is an example.